# Comparing the Reach of Profile Edits in the product-legal Plugin

Edits made through `/product-legal:customize`, the profile-editing skill of the Product Counsel plugin in anthropics/claude-for-legal, differ in how far their effects travel. The table sets out the effects that the skill states.

| Edit | Stated effect |
|---|---|
| Move a risk pattern from "fine" to "needs a real look" | `/is-this-a-problem` and `/launch-review` begin flagging it. Existing reviews are unchanged unless re-run. |
| Add a launch-review category | `/launch-review` gains a section for it, and `/is-this-a-problem` pattern-matches it in triage. |
| Tighten marketing claims posture | `/marketing-claims-review` flags more language as needing substantiation or reframing. |
| Change company name, industry, jurisdictions, practice setting or stage | The value is written to `~/.claude/plugins/config/claude-for-legal/company-profile.md` and affects all 12 plugins. |

The last row reaches furthest. Claude is told to note that any plugin reading the jurisdiction footprint now sees the new value.

The second row concerns the review framework, which lists what launches are checked against (privacy, IP, safety, claims, regulatory, accessibility, security and so on) and the depth given to each. The launch review process is a separate area. It holds intake through Jira, Linear, Asana or a doc, plus the review SLA, launch tiering and PRD location.

The third row describes tightening, and loosening is treated differently. The skill says the substantiation requirement is what `/marketing-claims-review` exists for, so weakening it defeats that skill. Claude is told to flag such guardrail degradation. The `[review]` flag, source attribution tags and `[verify]` tags on cited regulations are described as load-bearing and are not to be removed.